Jonas runs the help page for a bicycle repair shop. A visitor types a question into a form, and his PHP code ends up with that question as a plain string. He wonders whether he can hand the string to Claude as it is or has to wrap it in something.

It needs wrapping. In the Anthropic SDK for PHP, the `messages` argument of `$client->messages->create()` is an array whose items are associative arrays, each with a `role` key and a `content` key. The visitor's text goes in `content`, and the role is `user`:

```php
use Anthropic\Messages\Model;

$question = 'How often should I oil my chain?';

$message = $client->messages->create(
  maxTokens: 1024,
  messages: [['role' => 'user', 'content' => $question]],
  model: Model::CLAUDE_OPUS_5_6,
);
```

Here `$client` is an `Anthropic\Client`. The brackets are doubled even for one message: the outer pair is the list, the inner pair is the message.